**Managed `sandbox.credentials.preset` and `filesystem.disabled`**

`sandbox.credentials.preset` (Claude Code v2.1.341 or later) decides whether sandboxed commands can read common credential locations such as `~/.ssh`, and `"standard"` hides them. The value has an added effect when it is set in managed settings, the settings an organization deploys: from then on, only managed settings can turn on `filesystem.disabled`.

```json
{
  "sandbox": {
    "credentials": {
      "preset": "standard"
    }
  }
}
```